**Q: Can I call my Claude API tool `weather.get current`? Dots and spaces OK?**

No. The `name` of a client tool (a tool you define in the `tools` parameter and run in your own code) must match this regex:

```
^[a-zA-Z0-9_-]{1,128}$
```

That pattern permits uppercase and lowercase letters, digits, underscores and hyphens, with a length from 1 to 128 characters. Your proposed name fails on two counts, since neither the dot nor the space is in the allowed set. Names such as `get_weather`, `get_stock_price` or `weather-get-current` all match. If you generate tool names from method paths in your code, replace the dots with underscores or hyphens and keep the result within 128 characters.